# Claude Project Features Compared by Plan

The Claude changelog at claude.com, which records new features and improvements across Claude, ties several project features to particular plans. The four compared here fall into three plan groupings and two release stages, beta and general availability.

**Pro, Max, and Ultra plans**

- *Messaging between projects.* A user can let one project message their other projects. This feature is in beta.
- *Moving chats.* A user can move their own chats into their private projects. It is also in beta.

**Team and Enterprise plans**

- *The new Projects.* In this version of Projects, Claude runs related work as parallel threads. It is in beta on both plans.

**Eligible Claude Enterprise organizations**

- *Project tags.* This feature is generally available. Users can tag projects, chats, and sessions with codes their organization already uses, and they can see most of their spend by tag.

Project tags differs from the other three in two respects. It is the only one of the four announced as generally available rather than as a beta, and its availability carries a qualifier, since it is offered to "eligible" Claude Enterprise organizations.

Enterprise appears twice in the comparison, once beside Team for the new Projects and once alone for Project tags. Pro, Max, and Ultra are named together for both project messaging and chat moves. Each of those two betas concerns a user's own material: their other projects in one case, and their own chats and private projects in the other.